The **Continue without a limit** button doesn't remove spend caps in Linked billing, the Claude API beta that bills an app's usage to a customer's Claude organization. Clicking it on the approval page saves no new cap. If the customer saved a monthly cap for the app earlier, that cap stays in force. If they never did, their default cap applies. An app that isn't live yet is an exception, because separate cap rules for testing apply until then.